Convinced that he broke something, a developer on a stargazing-guide app starts combing through his Terraform values. His request for Anthropic to check a Google Cloud Storage bucket came back as a 503 with no error code.

That response isn't a failed check. In customer-owned storage, part of Enterprise Frontier Safeguards (beta), the Admin API's activate request asks Anthropic to check the setup. A 503 error with no `error.details.error_code` means that Anthropic couldn't run its check. A failed check looks different: it is a 400 with the code `storage_verification_failed`.

He should try the request again in a few minutes. If the 503 continues, he contacts his Anthropic account team. The attach request, which links an activated bucket to a workspace, can return the same codeless 503, and it has the same meaning and remedy.